**Why Claude Desktop refuses an SSH host or jump host**

An SSH session in Claude Desktop can be refused because of a jump host. Since the breaking changes in v3.1623.0 (2026-10-20), the `HostName` of every `ProxyJump` host, and of the host in a `ProxyCommand` of the form `ssh -W %h:%p host`, has to appear in every `sshHostAllowlist` that is set, whether in claude.ai admin settings or in Claude Code's managed settings. Under claude.ai admin settings the computer's own list counts too: admin approval does not admit a host that it omits, and SSH is off if it is empty or malformed. With none on the computer, the admin list alone decides.